# Two independent choices in compaction on demand

Compaction on demand, a beta feature of the Claude API, lets an application request a summary of its conversation and swap the returned block in for the messages it covers. The basic loop makes two choices implicitly: it summarizes everything, and the application waits for the result. Each choice can be changed.

## How much the summary covers

A summary paraphrases. When the latest exchanges contain exact wording that Claude has to see, such as a paragraph under revision, the application can keep those recent turns unchanged so that only the older ones are summarized. Compaction at a token threshold, the other beta variant, in which the API compacts at an input-token trigger, reaches this result by a different route: the application pauses after compaction and reinserts the turns.

## Whether the application waits

Some conversations cannot stop for a summary. In background compaction the summary request runs while work carries on, and the application installs the block when it arrives.

## The four combinations

The two options can be used together, which yields four configurations:

1. Whole conversation, application waits (the basic loop).
2. Recent turns kept, application waits.
3. Background compaction alone.
4. Background compaction with recent turns kept.

## When thinking enters the picture

Configurations 2, 3 and 4 raise a further matter for one group of applications: those that send thinking blocks back on a model with preserved thinking. For them, specific conditions determine whether the thinking in the kept turns stays valid. An application in configuration 1 can disregard those conditions, and so can one that does not return thinking blocks or that uses a model without preserved thinking.